Two weeks into a medical coding course, a student cannot keep straight why diagnoses and inpatient procedures are coded from different books, and he wonders whether one tool in Claude can cover both. The ICD-10 connector for Claude does. It serves the two HIPAA-mandated US code sets, which became effective October 1, 2015 and are updated annually. ICD-10-CM, the Clinical Modification, is for diagnosis coding; it is authorized by the World Health Organization and developed by the CDC's National Center for Health Statistics. ICD-10-PCS, the Procedure Coding System, is for inpatient procedure coding and is developed by CMS. When he practices, he can ask Claude about a diagnosis code such as E11.65, which belongs to ICD-10-CM, or a procedure code such as 0DTJ4ZZ, which belongs to ICD-10-PCS.